eDreams is a plugin listed in the Claude marketplace, at claude.com/marketplace/plugins/edreams, under the short description "Find flights and hotels." Its listing says that it helps a user search and compare flights and hotels in one place, and that this happens through a simple conversation. The listing presents this as a way to skip the hassle of comparing dozens of browser tabs.